**Finding out why a Claude API file download failed**

When `GET /v1/files/{file_id}/content` fails, the HTTP status alone may not identify the cause, since five of the endpoint's six specific errors share status 400. Two kinds of failure are possible: the general HTTP errors that any method can return, and the errors specific to Download File in the beta Files API. For a specific error, read the response body and follow `error`, then `details`, then `error_code`. The code, for example `organization_on_hold`, is the value of `error.details.error_code`.